After a year of writing every feature, answering every message, and preparing every report herself, the founder of a small tutoring platform asks what her job should really be. She suspects that doing each task by hand leaves little room for the decisions that nobody else can make.

Anthropic offered a view on this in its May 14, 2026 article introducing "The founder's playbook: Building an AI-native startup." In Anthropic's words, "The founder's role is shifting from individual contributor to orchestrator, allowing them to focus on the work only they can do." An individual contributor carries out the tasks personally, while an orchestrator directs how the work gets done. Anthropic presents this shift as part of how AI is reshaping the way startups are built. For the tutoring founder, the stated benefit is more attention for the work that only she can do.